Hours or even days of lost business operations could follow from the failure of just one component in a legacy system, according to Anthropic. Such a component is known as a single point of failure, and Anthropic describes legacy systems as plagued by them. The remedy it points to is a high-availability architecture, which it says removes these weak points. The claim appears among the risk reduction benefits in Anthropic's Code Modernization Playbook.